A chief investment officer wants advisors to enter reviews knowing how risky each portfolio is and how it might fare in a bad market, without a second round of preparation. The fictional Miller demo in Anthropic's Claude for Financial Advisors plugin says that on a real client three reads come from the portfolio analytics and risk platform and are folded in on the `/pre-meeting` document's first pass.

The first is volatility and risk drivers, 11.2% annualised in the sample. The second is stress test impact, which the sample labels "a hypothetical 2022-style rate shock on current holdings, not a forecast", costing an estimated 14.8%, about $355K. The third is allocation versus the closest model: the nearest match is Moderate Growth 65/35, while the household's assigned model is 60/35/5.